**From 36 wrong in 40 to 40 right in 40**

Thirty-six confident wrong answers out of 40 runs were recorded when Claude had to order two chart lines from the full image alone; the lines were separated by roughly 8 pixels. The count became 40 correct out of 40 once Claude could request magnified crops, which it did several times, each narrower than the one before. These figures come from the Widget-A versus Widget-E question in the Claude Cookbook zoom-tool recipe, a contrast tuned specifically for claude-fable-5, and smaller models miss it far more often.